Take an agent that must call the same lookup tool for a long list of items. Making one model round trip for each call means as many round trips as there are items. Claude can instead call your tools from code inside the code execution container, without a round trip per call. The Claude Platform feature for this is programmatic tool calling.